"Check what the extractor just produced," writes the lead agent of an appliance-repair company's manual-processing pipeline, and the checking helper has no idea what that refers to.

In a Claude Managed Agents (beta) multiagent session, every agent works in its own thread, a context-isolated event stream with a separate conversation history. The checker never saw the extractor's conversation, nor the lead's. What all threads do have in common is one container and its filesystem, so files carry results from one specialist to the next.

The fix is to put input and output paths in every task the lead hands out. The extractor's task names the manual to read and the JSON file to write. The checker's task names that JSON file, the original manual, and where to write its corrections. The lead's `system` prompt is the place to demand this of each delegation.